**`extract_between_tags`: a Python helper for tagged Claude output**

`extract_between_tags` is a Python function from the Claude Cookbook recipe "Prompting Claude for JSON mode" (March 3, 2024). Given a tag name and the text of Claude's reply, it returns a list of every string found between the opening and closing tags of that name. The recipe uses it after prompting Claude to wrap each JSON output in XML tags.

```python
import re

def extract_between_tags(tag: str, string: str, strip: bool = False) -> list[str]:
    ext_list = re.findall(f"<{tag}>(.+?)</{tag}>", string, re.DOTALL)
    if strip:
        ext_list = [e.strip() for e in ext_list]
    return ext_list
```